An allow rule in the Python Agent SDK approves matching tool calls so that they run without reaching the `can_use_tool` permission callback. That approval has a limit. Certain actions are not auto-approved by any permission mode, and an allow rule doesn't pre-approve those actions either. Writing an allow rule for such an action does not clear it in advance.